**`thread_not_found` when sending an async tool result**

`thread_not_found` is the error code, found in `error.details.error_code`, of the 404 that the Claude Messages API returns when it can't continue a message thread (beta, header `message-threads-2026-08-12`). A continue request that sends an async tool result can receive it, even on a thread used moments earlier. Code should be ready for it every time it sends a late result, the result of an async call delivered in a later request. This Python SDK helper reads the code:

```python
def error_code(e: anthropic.APIStatusError) -> object:
    body = e.body if isinstance(e.body, dict) else {}
    return ((body.get("error") or {}).get("details") or {}).get("error_code")
```